For a hotel group's audit console, a developer is writing one small HTTP helper through which every request for Claude organization data will pass. She wants the host, path prefix, and headers set once instead of copied into each call.

The Compliance API, which exposes an organization's Claude activity programmatically, is regular enough for that. Every endpoint lives under `/v1/compliance/*`, and every request takes the `anthropic-version` header, with a value such as `2026-10-21`. Her organization holds a Compliance Access Key, so requests go to `https://api.anthropic.com` with the key in the `x-api-key` header. Organizations using an Admin API key follow the same pattern.

A request built by her helper is equivalent to this cURL call:

```bash
curl --fail-with-body -sS \
  "https://api.anthropic.com/v1/compliance/activities?limit=1" \
  -H "x-api-key: $ANTHROPIC_COMPLIANCE_ACCESS_KEY" \
  -H "anthropic-version: 2026-10-21"
```